**Getting a 400 on Claude Opus 5.6 when I send `thinking={"type": "enabled", "budget_tokens": 10000}`. Is there a beta header or flag that turns the old mode back on?**

There is no way back to that mode on this model. Claude 4.7 and later models, including Claude Opus 5.6, return a 400 error whenever `thinking.type` is `"enabled"`, the setting known as extended thinking. Migration to adaptive thinking is therefore one-way on these models, with no rollback. To make the request valid, remove `budget_tokens`, set `thinking.type` to `"adaptive"`, and control the thinking depth with `output_config.effort`. In the Python SDK, those two arguments look like this:

```python
thinking={"type": "adaptive"},
output_config={"effort": "high"},
```

Pick the effort level by comparing levels on your own evaluations instead of converting the old budget number into a level.